`inferenceStreamIdleTimeoutSec`, labeled **Stream idle timeout**, is a configuration key of Claude Desktop on third-party (3P). It sets how many extra seconds the app waits for model output when a streaming response is sending nothing but keep-alive pings. The key applies only to the gateway provider, meaning a deployment where Claude Desktop sends model requests to an LLM gateway that you host, such as LiteLLM, Portkey, or an in-house proxy. It has been available since version 1.44121.1.